**Narration script: adding and attaching a CMEK key in the Claude Console**

*For a training recording on Claude Platform on AWS. The AWS KMS key already exists, and the presenter has the Admin role and has signed in through AWS.*

"CMEK stands for customer-managed encryption keys. Everything I'm about to do happens on the Data retention page, at `platform.claude.com/data-controls/retention`.

"I'm looking for **Encryption keys**. If you don't see it, choose **Organization** from the dropdown menu at the top.

"I click **Add key** and fill in two things. The first is a **Display name**. The second is **KMS key ARN**, where I select my key. When a key isn't listed, **Enter ARN manually** lets me paste its ARN. Then I click **Add**.

"Next I go back to the dropdown and choose the workspace. Under **Encryption key** I select the key I added.

"Pause the recording here if you're following along, because the attachment can't be undone. Once attached, the key can't be removed from this workspace or swapped for another. If someone deletes the key in AWS, Anthropic can't recover the data it protects. Attaching also switches on Access Transparency for the workspace if it wasn't on, and Access Transparency can't be turned off.

"I click **Save**. A checkbox asks me to confirm that I have read the CMEK documentation. I select it and click **Confirm**.

"The message reads **Workspace settings updated.** After the key takes effect, the calls to it are recorded in CloudTrail."